**Repo is in the channel's access table, Claude still says no GitHub access. Next step?**

Open a new thread before you investigate anything else. In Claude Tag, a new Slack thread picks up every configuration change, and a stale thread is one of the three causes of a "no GitHub access" or missing-repository reply.

In the new thread, ask Claude to read a file from the repository, naming the repository in the request. If the repository is granted to the channel, that read works. Should Claude instead report that the repository isn't available, isn't configured, or returned a 403, move on to the GitHub App installation at `claude.ai/admin-settings/source-control` and check that it covers the repository.